**In the TypeScript Agent SDK, my `UserPromptSubmit` hook returned `decision: "block"` plus `continue: false` for a message sent mid-turn. Claude still saw the text later. Why?**

Setting `continue: false` changes the outcome, even beside `decision: "block"`. For a message picked up while a turn is running, Claude Code then stops the message rather than dropping it. The same happens when the hook is a prompt hook that answers `ok: false` without `continueOnBlock: true`.

A stopped message waits for its own turn, and you receive a result for it. Its text stays in the conversation, so Claude sees it on the next turn. Claude Code drops a picked-up message only when the hook's output is a block alone; that message never reaches Claude, and no result arrives for it.